Setting up the Employment Legal plugin for Claude involves telling it where employees are located and how issues get escalated. The setup step asks which states and countries have employees and reads seed documents. It draws on the user's handbook and termination memos to learn two things: the jurisdictional footprint and the escalation rules. The skill that performs this cold-start setup is called `cold-start-interview`.